A solar installer's sizing tool shows a "how this was worked out" panel beside each estimate from Claude Sonnet 5.6. After the developer lowered `max_tokens`, the panel came up blank for complicated roofs. Turning streaming off in the hope of catching a partial explanation changed nothing.

With `display: "summarized"`, a thinking block in a Claude API response holds a summary of the reasoning. Claude Opus 5.6 and Claude Sonnet 5.6 deliver that summary only after the reasoning ends, so reasoning that is cut off leaves the block with no summary. A limit such as `max_tokens` can cause the cutoff, and so can a refusal or an error. Streaming and non-streaming requests behave alike.

The tool should check the response's stop reason and, when streaming, handle error events, then tell the user that the run ended early. It also needs to accept an empty `thinking` field without failing.